Analyzing student data while complying with district privacy requirements and regulations is the problem that the education company Panorama had to solve. Anthropic's case study credits a pairing of secure, private infrastructure from Amazon Bedrock with Claude's security features. John Kennedy, the former Mesa founder and CEO quoted there, said the arrangement addresses data security concerns "completely" and lets Panorama meet its obligation to protect sensitive student information while delivering powerful AI capabilities. The arrangement he meant is Claude in Amazon Bedrock.